**What that dated string is for**

A new hire inherits a meal-planning chatbot written with Anthropic's Python SDK. During cleanup she finds an odd dated string passed on the requests and considers deleting it:

```python
response = client.beta.messages.create(
    model="claude-opus-5-6",
    max_tokens=8192,
    betas=["compact-2026-09-04"],
    messages=history,
)
```

The string is a beta header. On Claude Platform, beta headers open up experimental features and new model capabilities ahead of their arrival in the standard API. This one, `compact-2026-09-04`, is required for background compaction, the Messages API beta that lets the bot request a summary of older messages while the user keeps chatting and swap it in afterward.

Because the bot relies on that feature, the value should stay. The example calls Claude Opus 5.6 on the Claude API, one of the select models that support the beta, and `history` holds the conversation's messages.